**Laying out an organization's Claude Code mod on disk**

To ship a policy mod, a plugin that runs code inside Claude Code, from a folder on users' machines, an organization arranges the files like this:

```text
/opt/acme/claude-plugins/
  .claude-plugin/marketplace.json
  plugins/acme-guard/.claude-plugin/plugin.json
  plugins/acme-guard/hooks/hooks.json
  plugins/acme-guard/hooks/register.js
```

The plugin occupies a subfolder, and a manifest at the top of the folder points to it through a relative `source` value. That manifest, which describes the directory marketplace, is `.claude-plugin/marketplace.json`:

```json
{
  "name": "acme-tools",
  "owner": { "name": "Acme" },
  "plugins": [
    { "name": "acme-guard", "source": "./plugins/acme-guard", "description": "Acme policy mod" }
  ]
}
```